**Q: My team works in a niche field, and generic document help only gets us halfway. What do the stock Agent Skills in the Claude API cover, and where would I learn to go further?**

The pre-built Agent Skills extend Claude with specialized expertise for tasks like creating documents, analyzing data, and processing files. Anthropic supplies four in the API: `pptx`, `xlsx`, `docx`, and `pdf`.

When you need knowledge particular to your field, you can build custom Skills with that domain-specific expertise. The Agent Skills Cookbook has examples of building your own, at https://platform.claude.com/cookbook/skills-notebooks-01-skills-introduction. So a general spreadsheet or slide task fits a pre-built Skill, while expertise that belongs to your domain is the case for a custom one.